An infrastructure engineer flagged a model for quicker responses, rolled out the change, and developers still can't switch the option on. His provider supports it, so he inspects his model list.

Two list problems block fast mode in Claude Desktop on third-party (3P) 20.10192.0 or later. The first is duplicate entries. When `inferenceModels` holds more than one entry for the same Claude model, every one of them needs `supportsFastMode` set to `true`. Leave one unmarked, and fast mode is unavailable for all of them. The second is a dated ID: an entry whose model ID finishes with a hyphen and a date, in the form `-YYYYMMDD`, never lets users enable fast mode.

The engineer finds that he listed Claude Opus 5 twice and marked only one entry. Marking both removes that block for Code sessions.